# Design note: satellite-based fire risk scoring with Claude's vision capabilities

**Problem.** Home insurers often require homeowners to trim trees around a property to reduce wildfire risk. Sending an inspector to every address is one way to check. Claude Academy's course on Claude with Google Cloud's Vertex AI presents an alternative: automate the assessment by giving Claude satellite imagery.

**Why vision fits.** Claude accepts images in messages and can describe them, compare them, count objects in them, or perform complex visual analysis. This design relies on the last of those. The system looks for three features: dense, close-packed trees near the residence, access routes that are difficult for emergency services, and branches that overhang the residence.

**Rejected prompt.** A one-line request such as "provide a fire risk score" leaves the method and the scale undefined. Image accuracy rises dramatically under the techniques used for text prompts, namely detailed guidelines and analysis steps, one-shot or multi-shot examples, and smaller subtasks.

**Chosen prompt.** The prompt leads Claude through five steps: residence identification, tree overhang analysis, fire risk assessment, defensible space identification, and a fire risk rating. Every rating level has stated criteria:

| Rating | Criteria |
|---|---|
| 1 (Low Risk) | No branches overhanging the roof, good defensible space |
| 2 (Moderate Risk) | Overhang under 25% of roof, some separation between canopies |
| 3 (High Risk) | Overhang on 25-50% of roof, connected canopies, multiple points of vulnerability |
| 4 (Severe Risk) | Overhang above 50% of roof, dense vegetation against the structure |

**Output.** Claude writes one summary sentence per step and ends with the numerical rating. In the course's test on a heavily tree-covered property, the result was a correct "3 (High Risk)".